A contract developer is adding meeting features to a Windows desktop app for a consulting firm. The partners want two things from their Zoom calls: an automatic recap, and a way to ask what was discussed. She needs to know where both features live in the SDK.

The Zoom plugin in Anthropic's knowledge-work-plugins GitHub repository, at `partner-built/zoom-plugin`, includes a Zoom Meeting SDK for Windows example on AI Companion features. In that example, the starting point is `IMeetingAICompanionController`, which provides Level 3 sub-helpers for AI-powered meeting features. Two features sit under it. Smart Summary covers the recap, and AI Query covers questions about meeting content. Each has its own current helper with its own getter on the controller, so she builds both features from the same object. The example file is `skills/meeting-sdk/windows/examples/ai-companion.md` inside the plugin directory.